A workflow that analyzes sales data and then builds a slide deck can be sent to Claude as a single Messages API call that draws on more than one Agent Skill (a packaged folder of instructions, scripts and resources). The request names Anthropic's `xlsx` and `pptx` Skills plus a custom Skill of your own, and enables code execution, which all Skills require. Every entry goes in `container.skills`, as this Python SDK call shows:

```python
client = anthropic.Anthropic()

skills = [
    {"type": "anthropic", "skill_id": "xlsx", "version": "latest"},
    {"type": "anthropic", "skill_id": "pptx", "version": "latest"},
    {"type": "custom", "skill_id": "skill_01AbCdEfGhIjKlMnOpQrStUv", "version": "latest"},
]

response = client.messages.create(
    model="claude-opus-5-6",
    max_tokens=4096,
    container={"skills": skills},
    messages=[
        {"role": "user", "content": "Analyze sales data and create a presentation"}
    ],
    tools=[{"type": "code_execution_20250825", "name": "code_execution"}],
)
```